How you access Claude decides whether Claude Code pushes your branch on gitlab.com, bitbucket.org, and Azure DevOps. A session that runs on a Claude API key, through a cloud provider like Amazon Bedrock, through a Claude apps gateway, or in a HIPAA-ready organization gets no push on those three hosts. The command with this restriction is `/ship`, which elsewhere can commit, push, and open a pull request.